Pricing for client-side fallback follows the number of retries. The feature is beta Claude SDK middleware that resends a refused Messages API request to the models you list, and each retry counts as its own request, charged at the prices of the fallback model that receives it. If Claude Opus 5.5 refuses and the retry goes to Claude Opus 4.8, the retry is charged at Claude Opus 4.8 prices. In some cases the refusal is billed as well.